Whenever Sofia wants a file explained, she copies its text out of her editor and pastes it into the prompt, because she doesn't want to wait for the assistant to go and open it.

Claude Code has a shortcut for this: an `@` file reference. Putting `@` before a path includes the file's content in the conversation without waiting for Claude to read it.

```text
Explain the logic in @src/utils/auth.js
```

Two size conditions apply. The content is included when it fits the token limit of Claude Code's Read tool, which is 25,000 tokens by default. A text file larger than 256KB isn't included. Sofia's short utility file qualifies, but a text log of several megabytes would exceed the 256KB cutoff and be left out.